**Tidying up a chat history in Claude**

Someone whose Claude app history has grown cluttered can handle conversations one at a time or remove many together. A single chat can be given a new name or removed, using the "Rename" and "Delete" options that belong to that conversation. When a whole batch needs to go, there is no need to open each chat separately, because the app supports deleting conversations in bulk from Recents with the "Delete Selected" button.